**Okay, so the upload worked and I've got the result in a variable called `file`. All I want now is a summary of the PDF from Claude. What would the full Ruby request be?**

Send an ordinary Messages API request whose user turn holds two content blocks: a `document` block that points at the uploaded file, and a `text` block with your instruction.

```ruby
message = client.messages.create(
  model: :"claude-opus-5-6",
  max_tokens: 16000,
  messages: [{
    role: "user",
    content: [
      { type: "document", source: { type: "file", file_id: file.id } },
      { type: "text", text: "Summarize this document." }
    ]
  }]
)
```

In this code, `file` is the object that `client.files.upload` returned, and its `id` identifies the PDF in the Claude Files API. The Files API is out of beta: with Anthropic Ruby SDK 1.64.0 or later, `client.files` works with no beta header.